Halfway through speaking a feature request to Claude Code, a product manager gets called to the door. She never pressed the key to finish, and on the way back she wonders whether the microphone has been recording the empty room all along.

She was using tap mode in Claude Code CLI voice dictation, where one tap of `Space` starts recording and a second normally ends it. The second tap is not the only way a recording ends. It stops by itself after 60 seconds with no recognized words, or after 10 minutes total. It also stops when she sends or edits the prompt.

If nothing was recognized while she was away, recording ended after a minute. Her words remain in the prompt unsent, and the footer gives the reason. Voice dictation works only with a Claude.ai sign-in and a local microphone.